**Q: I'm looking through what the Zoho Show plugin gives Claude. Does it have anything named for aligning or snapping things into place?**

It does. The Zoho Show plugin, which is listed in the Claude marketplace for creating, editing and managing presentation decks, has a group of five tools with "Anchoring" in their names:

- `createSdkPresentationAnchoringAlign`
- `createSdkPresentationAnchoringDistribute`
- `createSdkPresentationAnchoringFeasibility`
- `createSdkPresentationAnchoringSnap`
- `createSdkPresentationAnchoringStatus`

The two that match your wording end in Align and Snap. The other three end in Distribute, Feasibility and Status. All five start with the same prefix, `createSdkPresentationAnchoring`, so they are easy to pick out among the plugin's 24 listed tools.